To see which request headers are registered on an Anthropic OpenTelemetry destination, you can read their names but never their values, since the values are write-only. The list of names appears in `header_names`, one of the attributes that the Anthropic Terraform provider reports as read-only on the `anthropic_telemetry_destination` resource. The other five are the creation time `created_at`, the last-change time `updated_at`, the latest delivery results in `delivery_health`, the delivery status in `state`, and `id`, a unique identifier that looks like `tdst_...`.